Founders who want exercises, frameworks, and ready prompts for applying Claude throughout the life of a startup are the audience for a practical playbook that Anthropic released on May 14, 2026. Its subject is how founders are using AI at each point in building a company, and its title is "The founder's playbook: Building an AI-native startup."